**Who is allowed to charge usage to linked customers**

Billing the customers who linked your OAuth app is reserved for a single non-human account in your Claude organization, the same one your back end uses as its identity on the Claude API. That account also can't be borrowed from another app that already uses it in this role. Linked billing, a beta feature of Claude Platform, calls this account the app's operator service account.